The pdf-lib invoice example in the PDF skill reference of Anthropic's anthropics/skills repository builds table-like content from an array of rows. It loops over the rows and draws every cell with `page.drawText`, increasing the x position by 120 for each column and decreasing the y position by 25 for each new row. Positions near the top of the page derive from the page height: `height - 50` places the title and `height - 150` starts the table.

```javascript
const items = [
    ['Item', 'Qty', 'Price', 'Total'],
    ['Widget', '2', '$50', '$100'],
    ['Gadget', '1', '$75', '$75']
];

let yPos = height - 150;
items.forEach(row => {
    let xPos = 50;
    row.forEach(cell => {
        page.drawText(cell, { x: xPos, y: yPos, size: 12, font: helveticaFont });
        xPos += 120;
    });
    yPos -= 25;
});
```